**A follow-up posted outside any thread**

Jun, a retail buyer, posts in the main flow of `#merch`: "`@Claude` which supplier did we pick for tote bags?" An hour later he posts another top-level question that assumes the first, and Claude follows along.

Claude Tag has a channel session that explains this. A Slack channel where Claude works at the top level, outside threads, carries one session for the channel itself, separate from every thread's session. It reads the channel's top-level messages and handles top-level @-mentions, so context carries across separate top-level asks in that channel.

Bigger jobs move elsewhere. When Jun asks for a full comparison of supplier quotes, a task that needs investigation, tools, or a longer exchange, the channel session starts a dedicated session in a thread under his message.